**Q: I'm writing a one-off Deno command for an Agent Skill. How do I let the tool touch files, and how do I keep its options from being mixed up with Deno's?**

`deno run`, which ships with Deno, runs scripts directly from URLs or specifiers, so your `SKILL.md` can contain a command like this:

```bash
deno run npm:create-vite@6 my-app
```

Filesystem or network access requires permission flags, such as `--allow-read`. To separate Deno's flags from the tool's own flags, use `--`. This ESLint command shows both:

```bash
deno run --allow-read npm:eslint@9 -- --fix .
```

Here `--allow-read` is a Deno permission flag, `npm:eslint@9` is the specifier of the package to run, and `--fix .` after the `--` separator belongs to ESLint.